**Q: New to this. A teammate's stdio MCP config for the Python Agent SDK has no `type` key, just a `command`. Is it broken?**

It's valid. In the Claude Agent SDK for Python, `McpStdioServerConfig` is a `TypedDict` whose only required key is `command`, a string. The `type` key, whose value is `"stdio"`, is optional for backwards compatibility. You can also add `args`, a list of strings, and `env`, a dict of strings to strings; both are optional.

```python
minimal = {"command": "my-mcp-server"}

full = {
    "type": "stdio",
    "command": "python",
    "args": ["server.py"],
    "env": {"LOG_LEVEL": "debug"},
}
```

Stdio is the only one of the four `McpServerConfig` variants that can omit `type`. The SSE, HTTP and in-process SDK variants all require it.